**Q: I typed `/mcp` on my phone and got some text, then typed it at claude.ai/code and got a connector directory. Neither was the picker I know from the terminal. Which one is broken?**

Neither. Over Claude Code Remote Control, which lets you drive a session on your machine from another device, a bare `/mcp` behaves differently on each surface:

- **Claude mobile app:** it returns a text summary of MCP server status instead of opening the picker.
- **Web (claude.ai/code):** `/mcp` on its own opens a directory of claude.ai connectors instead of returning that summary.

If your goal is to read the status of the session's MCP servers while away from your terminal, send `/mcp` from the mobile app.